`screen-recorder` is a skill in the VideoDB plugin for Claude. The plugin's marketplace listing describes it as covering screen recording and live video "with prior notice and consent from affected people." The skill connects cameras or live streams, with RTSP, RTMP and HLS named as the streaming protocols. It also monitors events and sends webhook alerts.